Priya, a protocol writer, used the same tool last month for a catheter study and is now starting on an antibody therapy. She wants to know whether she will get the right regulatory research and whether she can follow what is being looked up.

The clinical-trial-protocol skill in Anthropic's anthropics/healthcare repository branches on the `intervention_type` value, which comes from `waypoints/intervention_metadata.json`. Step 2.2 of its research reference, Drug/Biologics-Specific Regulatory Research, runs only if `intervention_type` is "drug" or "biologics". Devices have their own separate step.

Step 2.2 also tells Claude to inform the user when querying databases or reviewing documents. The reference sets formats for those messages:

```
🔍 Searching [DATABASE] for [terms]...
📄 Reviewing [TYPE]: [name/number]...
```